**Proxy rules for Managed Agents deployments: need PATCH or DELETE?**

*Configuring an outbound proxy that allowlists HTTP methods. What do deployments and their runs use?*

Two methods cover these Claude Managed Agents (beta) operations. The scheduled deployment operations CreateDeployment, UpdateDeployment, PauseDeployment, UnpauseDeployment, ArchiveDeployment and RunDeployment all use `POST`. The deployment run operations ListDeploymentRuns and GetDeploymentRun, which read the record of each trigger attempt, both use `GET`. Updating and archiving are `POST` requests too, so neither needs `PATCH` or `DELETE`.

```
POST /v1/deployments
POST /v1/deployments/{deployment_id}
POST /v1/deployments/{deployment_id}/pause
POST /v1/deployments/{deployment_id}/unpause
POST /v1/deployments/{deployment_id}/archive
POST /v1/deployments/{deployment_id}/run
GET  /v1/deployment_runs?deployment_id=...
GET  /v1/deployment_runs/{deployment_run_id}
```